# A state machine for thinking events in a Claude API stream

A client that renders a streamed Claude Messages API response can track each content block by its `index` and move it through a few states.

| State | Event | Next state |
| --- | --- | --- |
| None | `content_block_start` with type `thinking` | Open |
| Open | `content_block_delta` of type `thinking_delta` | Open |
| Open | `content_block_delta` of type `signature_delta` | Signed |
| Signed | `content_block_stop` | Closed |
| None | `content_block_start` with type `redacted_thinking` | Complete |

The opening event for a thinking block has both fields blank:

```sse
event: content_block_start
data: {"type":"content_block_start","index":0,"content_block":{"type":"thinking","thinking":"","signature":""}}
```

Exactly one `signature_delta` follows the text deltas. It delivers the signature, which is the encrypted full thinking.

**The redacted path.** A `redacted_thinking` block, returned when reasoning is redacted for safety, needs no assembly because it arrives entire in `content_block_start`. The Complete state should still tolerate further input, since an estimated token count can follow.

**The Open loop.** Append whatever each `thinking_delta` holds. An empty one says nothing about the block's final text, for it can occur in a block that has text too. Sizes vary as well: batching in the stream can put big chunks among small ones.

**How often the machine runs.** A response can contain no thinking blocks, a single one, or a consecutive series, and each holds reasoning or one progress update. They precede `text` and `tool_use` blocks, yet with server tools another can open after a tool result within the response, so keep accepting new ones until the stream ends.

Use this machine for display. For the message that you store and resend, rely on the SDK's final-message helper, which keeps every block's signature.